**Thinking blocks when a fallback model answers a refused Claude request**

A Claude conversation can hold `thinking` and `redacted_thinking` blocks that record a model's reasoning. After a refusal, a permitted fallback model answers without the declining model's reasoning, because none of the permitted fallback models can read it. The unreadable blocks cause no failure: the API drops them, returns no error and bills nothing for them.

What you do with earlier blocks depends on the kind of retry. Server-side fallback and client-side fallback manage them for you. In a retry you write yourself that sends a credit token to redeem fallback credit, the blocks must go out unchanged, since removing them fails the match with the refused request. In your own retry with no token, either choice is valid, and keeping them is right when the fallback model can read them. Some models, for example, read the blocks of Claude Haiku 5.5.

The `thinking` request field needs separate attention, in two cases.

First, `thinking: {"type": "between_tools"}` is accepted by Claude Sonnet 5.5 alone. A retry elsewhere must omit `thinking` or use a type the fallback model accepts. Only omission preserves a credit token, and only when the refused request sent `server-side-fallback-2026-07-01`.

Second, Claude Opus 4.8 runs without thinking when the field is absent. To keep thinking on a retry there, put `{"type": "adaptive"}` on the first request as well. Introducing it only at retry time fails a credit token's match.